Serving a particular version of an organization-owned Plugin through the Claude Enterprise Plugins API requires that version's explicit ID, because the shortcut `latest` is not allowed. A version ID starts with `pluginver_`, as in `pluginver_01KaZmQpRsTuVwXyZ2b4c6d8`, and a Plugin ID starts with `plugin_`, as in `plugin_01JyHfbRkZvD1gW7oTqXc3Ne`. The named version gets served and pinned, with no way at present to unpin it. In the Update Plugin endpoint, the version ID goes in the body as the string `served_version_id`, and the Plugin ID fills the `plugin_id` path parameter of `POST /v1/organizations/plugins/{plugin_id}`.